A screenwriting assistant keeps an entire draft script in the prompt cache. When a scene request is refused, the developer's own code resends it to a second model, and the bill shows the script being cached all over again.

Fallback credit, a beta feature of the Messages API, lowers that cost. The refusal returns a `fallback_credit_token`, and a retry carrying it pays the cache read price for what the first model read from cache. A beta header switches the feature on, and the valid values depend on the cloud platform serving the request.

The Claude API, Claude Platform on AWS, Claude Models on Google Cloud (Anthropic managed) and Microsoft Foundry take `fallback-credit-2026-07-01`, `server-side-fallback-2026-07-01`, `fallback-credit-2026-06-01` or `server-side-fallback-2026-06-01`. Amazon Bedrock, Amazon Bedrock (bedrock-runtime) and Claude Models on Google Cloud (Google managed) list only the two `fallback-credit-` values.